# Design note: exporting OpenTelemetry from Code Mode sessions in Claude Code

**Context.** Code Mode is an experimental Claude Code feature that is off by default. With it on, Claude writes JavaScript that makes several tool calls in one step, and a tool named `REPL` runs that code. A team that collects OpenTelemetry data should settle what it exports and what it audits from before its users turn the feature on.

**Where calls appear in traces.** On Claude Code v2.1.333 or later, the calls made from code sit under the `claude_code.tool.execution` span of the `REPL` call that ran the code. Their span types match those of a call that Claude makes directly.

**What to export.** A piece of code can read far more than it hands back to Claude. If the backend shouldn't receive what calls from code return, `OTEL_LOG_TOOL_CONTENT` stays unset. That step isn't enough alone, because four other variables can each send parts of the same output. Leave these unset as well:

- `OTEL_LOG_TOOL_DETAILS`
- `OTEL_LOG_RAW_API_BODIES`
- `OTEL_LOG_ASSISTANT_RESPONSES`
- `OTEL_LOG_USER_PROMPTS`

**What to audit from.** Spans are not a dependable audit record for Code Mode. After code makes many calls, spans can be lost in two situations: Claude Code exits right away, or the collector falls behind. Export OpenTelemetry events alongside traces and treat the events as the audit record.

**Collector requirements.** Events can be lost too. To avoid that, the collector must respond quickly and accept large requests.